**What status code goes with `prompt is too long`?**

That message comes with HTTP 400 and the error type `invalid_request_error`. The Claude API sends it when the input exceeds the model's context window.

Many developers expect 413 Request Too Large here, but 413 is a separate error with the type `request_too_large`. It covers a request body above the maximum size or image data that is too large. Context window overflow does not belong to it.

For error handling, this means a branch keyed on 413 will miss context overflows. Since 400 also covers malformed JSON, missing parameters and other validation problems, check the message for `prompt is too long` to single out this case. Neither error is retryable.